`credential_already_exists` is an HTTP 409 error code in the Claude API beta reference. It means another credential of the Bundle (the resource that holds credentials) has the same `allowed_hosts` and `path_prefixes`. The details object, `BetaCredentialAlreadyExistsErrorDetails`, gives that other credential's identifier, which starts with `apc_`, alongside the code:

```
credential_id: string
error_code: "credential_already_exists"
```